**Why avoided subjects get more time in the law-student plugin**

Weak and avoided subjects are given more scheduled hours and more drill sessions than strong ones by `/law-student:study-plan` and `/law-student:bar-prep-questions`, two skills in Anthropic's claude-for-legal law-student plugin. To weight the schedule this way, the plugin has to know what the student finds easy, what they find hard and which subject they keep putting off, the last being the one it singles out for drilling. It learns this in about a minute, in Part 3 of `/law-student:cold-start-interview`.